An hour after pushing a new collector address to her pilot group, a help desk lead sees nothing arriving at the new OpenTelemetry collector. The pilot users have had Claude Desktop on third-party (3P) open since morning.

The open app is the first thing to address. Claude Desktop on 3P reads `otlpEndpoint` (the collector's base address) and `otlpHeaders` (the routing headers) at launch, so users must restart the app after either one changes.

Her verification has three steps:

1. Ask a pilot user to restart Claude Desktop.
2. Have that user send a message in the app.
3. Check the collector's own request logs to confirm that data is arriving.

The collector's logs are the place to look because the app generally stays silent when the collector refuses requests or can't be reached. Only a user who sends a rating of a reply sees an error.